Because every pitch deck template carries a style of its own, Claude is asked to study that style before adding content. Which colors mark headers, backgrounds and accents? What fonts and sizes are preset? Do content boxes use sidebars, borders or shading? Which bullet symbols appear, and how do parallel sections line up? These questions make up "Note Template Conventions," the second step of template analysis in the Content Mapping Reference of the pitch-deck skill, which ships with the Pitch Agent plugin in Anthropic's anthropics/financial-services repository.